**Limiting which remote MCP servers plugins can connect (Claude Desktop on 3P)**

An administrator of a third-party (3P) Claude Desktop deployment can restrict marketplace and user-installed plugins to an approved set of remote MCP (Model Context Protocol) servers by listing URL patterns. With no list configured, plugins face no limit. With a list that contains nothing, they can connect none. The managed-configuration key for this list is `allowedPluginMcpServers`, an object array that the app has supported since version 2.2553.0. Unless `parentSettingsBehavior: merge` is in place, Claude Code managed settings usually take priority.

```json
{"allowedPluginMcpServers": []}
```

The empty array above permits no remote plugin servers.